**Porting a filtered event listing between Claude Managed Agents clients**

Moving code that fetches only certain kinds of past session events from one client to another means renaming one parameter. In Claude Managed Agents, which is in beta, a curl request expresses the filter as `types[]`, and the CLI uses the flag `--type`. C# and Go code capitalizes it as `Types`. Python keeps it lowercase as `types`:

```python
client.beta.sessions.events.list(
    session.id,
    types=["agent.tool_use", "agent.tool_result"],
)
```